Kenji's proxy in front of Amazon Bedrock rejects anything that lacks the company's token header. Chat requests from the Claude apps gateway pass through fine, yet token-counting calls keep getting refused, and he suspects a typo in his config.

The config is probably correct. The fixed headers set under an upstream's `headers:` in `gateway.yaml` (Claude Code v2.1.277 or later on every replica) are not sent on every call. The gateway leaves them off Amazon Bedrock's `CountTokens` call, which it makes for `/v1/messages/count_tokens` and also for a request the client abandoned. The fix belongs in the proxy: let `/model/{id}/count-tokens` through without these headers.

A second call goes out without them too, the Workload Identity Federation token exchange. A proxy rule that demands the header on that exchange will not find it.